# How to update Claude Code self-hosted runners for server-side auto mode checks

Auto mode's checks are moving from Claude Code to the server. Operators of self-hosted runners (public beta, Team and Enterprise plans) should update before February 16, 2027. Run these steps first on one runner in its own test environment. On-demand runners aren't restarted; use a newly started runner instead.

1. Confirm that any proxy or gateway passes auto mode's checks through.
2. Install the latest Claude Code version, at least v2.1.345. Runners with server-side checks already on need this too.
3. Remove `CLAUDE_CODE_AUTO_MODE_SERVER=0` and `CLAUDE_CODE_DISABLE_EXPERIMENTAL_BETAS=1`, which turn the checks off. If your gateway or cloud provider needs the second one, keep it and set `CLAUDE_CODE_AUTO_MODE_SERVER=1` in the runner's environment, or in managed settings if the betas variable is set there. That override doesn't work for sessions that call the Anthropic API directly or through `HTTPS_PROXY`.
4. Set trusted connection settings from repositories on the runner too, because auto mode won't be able to use settings found only in a repository's Claude Code settings. This covers Amazon Bedrock or Google Cloud settings and proxy or certificate variables such as `HTTPS_PROXY` and `NODE_EXTRA_CA_CERTS`. On the runner they apply to every repository. Leave out `ANTHROPIC_BASE_URL`, which the runner overwrites.
5. If a wrapper script passes only certain variables, add `CLAUDE_CODE_AUTO_MODE_SERVER` and those from step 4.
6. Restart the idle runner and confirm that server-side checks are on. A missed step 4 won't show up in this test. Follow the advice in any `Claude Code started without` log message.

Repeat on the other runners, having sessions push their work before each restart. If sessions break, have them push, undo the changes, and restart the runner when idle. That rollback works only until February 16, 2027.